After the last workspace is detached, a customer-owned bucket in Enterprise Frontier Safeguards (EFS, in beta) changes status, yet objects may still be arriving. On Google Cloud, verify directly: issue harmless test requests, free of sensitive data, from every workspace, and keep listing `slab/` until the output gains no objects.

```bash
gcloud storage ls --recursive --long gs://acme-claude-retention/8a3f2c1e-5b7d-4e9a-a1c6-2f4e8d0b7c35/safeguards-data/slab/
```

The status to distrust is `draining`, shown as **Draining** in the Claude Console. It carries no end date and can appear ahead of time.